The forms skill belongs to the Turbooffice plugin for Claude, which works real estate deals in TurboOffice. It handles a form from the brokerage's library when no other skill in the plugin composes that form. Examples are a disclosure, an addendum, a repair request, a touring or agency agreement, and a form that is the brokerage's own.